Refused while fetching the settings in effect for a Claude organization, a developer at a snowplow dispatch company reasons that an administrator-level credential must outrank the current one and swaps it in. The refusal stays.

These calls go to the Claude Platform Compliance API, where access depends on scopes (named permissions on a key). The `read:compliance_org_data` scope authorizes the organizations, roles, groups and effective-settings endpoints, plus the Security posture endpoint. The read-only `read:org_audit` scope is also accepted there.

A Console Admin API key (`sk-ant-admin01-...`) created on the Admin keys page in the Claude Console can't hold `read:compliance_org_data`, which is why the swap changed nothing. The original Compliance Access Key (`sk-ant-api01-...`) was made without the scope and can't be edited. To clear the 403 `permission_error`, the developer creates a new Compliance Access Key with `read:compliance_org_data` selected.